**`limit` on List Skill Versions**

`limit` is an optional numeric query parameter of the Claude API's beta List Skill Versions endpoint, `GET /v1/skills/{skill_id}/versions`. It controls how many results come back on each page. The minimum is 1, the maximum is 1000, and a request that omits it gets the default of 20.

```bash
curl "https://api.anthropic.com/v1/skills/$SKILL_ID/versions?limit=100" \
    -H 'anthropic-version: 2026-10-21' \
    -H "Authorization: Bearer $ANTHROPIC_API_KEY"
```

This call sets the page size to 100.